`IZoomSDKVideoRawDataDelegate` is the delegate type used for raw video in Step 4 of the Zoom plugin's Meeting SDK Bot (Linux) guide. The bot hands it to `subscribe` on the video helper, which it gets from the meeting service's video controller. The returned `SDKError` is compared with `SDKERR_SUCCESS`, and any other value counts as failure:

```cpp
IZoomSDKVideoRawDataDelegate* videoDelegate = new MyVideoDelegate();
SDKError videoErr = meetingService->GetMeetingVideoController()
    ->GetMeetingVideoHelper()
    ->subscribe(videoDelegate);

if (videoErr != SDKERR_SUCCESS) {
    cerr << "[VIDEO] Subscribe failed: " << videoErr << endl;
}
```